**Renaming a label on an agent**

To rename a label from `team` to `group` on an agent in Claude Managed Agents (beta), sending only the new key is not enough. The new key would be added and the old one would remain, as an update never drops a key just because it is absent. One request can do both jobs by giving the new key its value and the old key `null`, written `None` in Python. Both entries go in the `metadata` field.

```python
client.beta.agents.update(
    agent.id,
    metadata={"group": "platform", "team": None},
)
```